# Troubleshooting: a channel plugin no longer pushes messages into Claude Code

**Symptom.** A channel plugin, meaning a plugin that pushes messages into Claude Code sessions, is blocked for people in your organization. Check the two managed-only settings below in order, since the second matters only after the first lets channels through.

**Cause 1: the organization recently deployed managed settings.** Anthropic Console accounts that authenticate with an API key get channels by default. When the organization deploys managed settings, Claude Code blocks channels on those accounts too. Add this key to the managed settings:

```json
{
  "channelsEnabled": true
}
```

**Cause 2: the plan blocks channels by default.** This table shows the result when `channelsEnabled` is unset or `false`, which mean the same thing.

| Account | Channels |
| :- | :- |
| claude.ai Team or Enterprise plan | Blocked |
| Console account with managed settings | Blocked |
| Pro, Max or Ultra plan | Allowed |
| Console account without managed settings | Allowed |

For either blocked row, the fix is again `"channelsEnabled": true`.

**Cause 3: the plugin is missing from your allowlist.** `allowedChannelPlugins` decides which channel plugins can push messages. Unset, it leaves the default Anthropic allowlist in force. Set, it replaces that default, so a plugin that the default allowed needs its own entry in your list.

**Cause 4: the allowlist is empty.** The value `"allowedChannelPlugins": []` is not the same as omitting the key. An empty array blocks every channel plugin unless a user loads the plugin with the `--dangerously-load-development-channels` flag. Remove the key to return to Anthropic's default list, or add entries for the plugins you want.